A legal ops manager asks for a contract review delivered as a Google spreadsheet, but he isn't sure his setup lets Claude create files in his account.

The Google Sheets output spec of the tabular-review skill, part of the corporate-legal plugin in Anthropic's claude-for-legal repository, gives three ways to write the file, in order of preference:

1. A connected `gdrive` or `gsheets` MCP with write/create capability.
2. The Google Sheets API via ADC, the credentials set up with `gcloud auth application-default login --enable-gdrive-access`.
3. A fallback of CSV files that the user imports into Sheets manually, plus a `format-instructions.md` explaining how to apply the color coding and data validation by hand.

The spec tells Claude not to assume write access it hasn't verified: check first, then fall back gracefully. If neither of the first two paths works for this manager, he receives CSVs and the instructions file.